A sports statistics chatbot was tuned on Claude Sonnet 4.6, and its developer can't find an Azure-hosted version of that model in Microsoft Foundry.

None exists. Foundry offers these models only hosted on Anthropic, meaning inference runs on Anthropic infrastructure:

- Claude Fable 5.2, 5.1, 5 (`claude-fable-5-2`, `claude-fable-5-1`, `claude-fable-5`)
- Claude Mythos 5.2, 5.1, 5 (`claude-mythos-5-2`, `claude-mythos-5-1`, `claude-mythos-5`), all limited availability
- Claude Opus 5.6, 4.7, 4.6 (`claude-opus-5-6`, `claude-opus-4-7`, `claude-opus-4-6`)
- Claude Opus 4.5 (`claude-opus-4-5`), deprecated
- Claude Sonnet 4.6 (`claude-sonnet-4-6`)

Claude Mythos Preview is separately available on Foundry as a research preview for invited customers.

The developer can deploy Claude Sonnet 4.6 hosted on Anthropic, which uses the Global Standard deployment type. If Azure hosting matters more, Claude Sonnet 5.6, 5.5, and 5 offer it.